Two developers at a game studio share the work of localizing quest dialogue with Claude. One submits the bulk translation job. The other writes a script to collect the output, and the job is missing from the script's view. Their requests turn out to run in different Workspaces.

The Message Batches API on Claude Platform processes many Messages API requests asynchronously as a Message Batch, and batches are scoped to a Workspace in the Claude Console. A request can view all batches, along with their results, that were created within the Workspace it runs in.

The fix is to run the collection script's requests in the same Workspace where the translation batch was created. From there the script can see that batch, its results, and every other batch created in that Workspace.